Addressing one customer-managed encryption key (CMEK) registration on Claude Platform on AWS means URL-encoding the KMS key ARN and using the result as `{id}` in `/v1/organizations/external_keys/{id}`. The HTTP method then determines which IAM permission applies: a `GET` on that path needs `GetKey`, and a `POST` needs `UpdateKey`. Fetching the whole collection of registrations uses the path without an ID, `GET /v1/organizations/external_keys`, and AWS IAM checks that request against `ListKeys`.